At least 2 alternative approaches, with the pros and cons of each, are required in a strategic brief from the chief of staff agent in Anthropic's claude-cookbooks repository. They fill the Alternative Options section, which follows Strategic Recommendation. That earlier section sets out four things: the recommended action plan, success metrics, a timeline with milestones, and risk mitigation strategies. Both sets of requirements come from the `strategic-brief` slash command in this Claude Agent SDK example.